A freight broker's rate checker has Claude search the web and run code, and a status panel displays what the code printed. For some results the Go service has nothing readable to show, so the developer needs to know what else can fill the panel.

Those are encrypted results. In the Anthropic Go SDK, a `CodeExecutionToolResultBlock` whose `b.Content.Type` is `"encrypted_code_execution_result"` has no readable stdout. Three things remain usable: the exit code, the error stream and the generated files.

```go
case anthropic.CodeExecutionToolResultBlock:
    if b.Content.Type == "encrypted_code_execution_result" {
        fmt.Println("exit:", b.Content.ReturnCode, "stderr:", b.Content.Stderr)
        for _, output := range b.Content.Content {
            fileIDs = append(fileIDs, output.FileID)
        }
    }
```

This case belongs in a `switch b := block.AsAny().(type)` over `response.Content`, with `fileIDs` declared as a `[]string`. The block type can appear when another tool lists code execution in its `AllowedCallers`, which `web_search_20260209` and later do by default. The panel shows `Stdout` only when the type is `"code_execution_result"`.